A QA tester on a Mac has Claude Code click through a desktop app that her team builds. She granted access to the app at nine in the morning, and she wants her follow-up request after lunch to go ahead without granting the same access again.

The feature involved is computer use on macOS, in which Claude operates apps that the user has allowed. Claude Code 2.1.345 (December 10, 2026) changed it so that, when the user types a new prompt, Claude can again use the apps allowed in the last 24 hours. The tester's morning approval falls inside that window, so typing her afternoon prompt is enough. An app that she allowed two days earlier falls outside the 24 hours and isn't covered by this change, which was listed for macOS.